**Description and Discernment as a Loop for Creative Practice**

Claude Academy's course "AI Fluency for Creative Work" has a lesson in which creators turn their attention to their own practice. Its video, "Description and Discernment for Your Practice", runs 9 minutes and examines that practice through what the course calls the inner loop of Description and Discernment.

The loop has two movements. First, a creator articulates what they do, how they do it, and how they work. Second, the creator uses that articulation to build explicit standards against which work can be evaluated. The first movement supplies the material for the second, because the standards are made from the description.

Two limits explain why the lesson asks for both movements. An AI cannot serve a practice that its owner has never described. A creator also cannot evaluate output against standards that were never made explicit. Skipping the description leaves the AI with nothing to serve, and skipping the standards leaves the creator with nothing to measure the result against.

The loop does not run once over the practice as a whole. The course separates a creative practice into three layers, named Product, Process, and Performance, which correspond to what you make, how you make it, and how you work. Every one of the three runs a Description and Discernment loop of its own. A songwriter who has described her finished songs in detail and written standards for them has therefore completed the loop for Product only. The steps by which she gets to a song, and her behavior as a working creator, still need their own descriptions and their own standards.